Amara, who coordinates volunteers for a food bank, has a prototype of a shift sign-up page that is almost right. A heading needs rewording, one card needs a different layout, and she wants to see the page when no shifts are left. After retyping the heading she hunts for a way to keep her work before closing the laptop.

Claude Design has no Save button, because changes save as they are made. Her retyped heading is already kept.

She has three ways to refine the design. She can change it by hand on the canvas, as she did with the heading. She can leave a comment for Claude on a single element, which suits the card. For a larger change, such as the new empty state, she can ask in the conversation.